**Q: 27 regions for Claude on Bedrock, I was told. Does that number apply to Managed Agents?**

It doesn't. The 27 figure counts AWS regions for the Messages API on Claude in Amazon Bedrock (`bedrock-mantle`). Claude Managed Agents on Amazon Bedrock is available in 14:

- **Americas:** N. Virginia, Ohio, Oregon, Canada Central, São Paulo
- **Europe:** Frankfurt, Stockholm, Ireland, London
- **Asia Pacific:** Tokyo, Seoul, Mumbai, Singapore, Sydney

Several regions serve the Messages API but are absent from the Managed Agents list. Examples are N. California (`us-west-1`), Paris (`eu-west-3`) and Melbourne (`ap-southeast-4`). Compare your deployment region with the 14 above before you plan an agent there.